About 35 cents per try is all that a two-person studio making a knitting-pattern app can spend on automated code fixes. One founder favors the bigger model working lightly, and the other favors the smaller model left as it comes.

Both options exist on the Claude Platform through model choice and effort, the setting that trades cost for intelligence. On Anthropic's internal agentic-coding benchmark, graded by each repository's tests, Claude Sonnet 5.5 alone at its default, `high`, scored 77.8% for $0.33 USD per attempt. Claude Opus 5.5 alone at `low` scored 74.8% for $0.35 USD. At this price, Claude Sonnet 5.5 at `high` came out 3 points ahead and slightly cheaper, which makes it the first one to try.

Each figure rests on one attempt per task, with 369 of 370 tasks scored, so the studio should confirm the order on its own tickets.